Over a long exchange with a screenshot tool on a remote Model Context Protocol (MCP) server, earlier captures pile up in the history that an application resends on each turn. The beta MCP connector (`mcp-client-2026-11-21`) has the application pass those assistant messages back untouched, images included. They aren't exempt from anything: every resent tool image counts toward the image limits of that Messages API request.